**Hard questions time out while easy ones stream fine**

A chat service streams Claude API responses, and the timeouts cluster on prompts where Claude thinks. The place to look is the timeout in the service's own client or in a proxy along the path, since either can end a stream during thinking. Two remedies exist. Configure a longer timeout, or have the client or proxy reset its timer whenever it receives an event of any kind.